# Decision guide: changing instructions or tools in a compacted Claude conversation

This guide is for Claude API conversations that use on-demand compaction (beta header `compact-2026-09-04`) with a model that has preserved thinking, for example claude-sonnet-5-6. Such a model checks earlier thinking blocks against the conversation that produced them. Kept turns are those that follow the compaction block, and the aim is to avoid invalidating their thinking.

**You need to add an instruction or change which tools are available.** Append the change to `messages` and leave the top-level `system` and `tools` alone. This route doesn't fail the prefix check.

**You need to replace `system` or `tools` themselves.** Compact the entire conversation so that no turns are kept, and make the change on the request after that.

**You can accept losing kept thinking.** A later request may use another `system`, other `tools`, or another model that supports on-demand compaction. The API still accepts the block, but the kept thinking can become invalid.

**An earlier mid-conversation instruction was summarized away.** A `role: "system"` entry inside the compacted range gets summarized like any other message. Its text instruction and its per-message effort level no longer apply, although a tool change it made can carry over. To restore an instruction, an effort level or a tool change, state it again and order the next request's `messages` like this:

1. The compaction block
2. Any kept turns
3. The new `user` message
4. The `role: "system"` message containing the restated change

From then on, those entries stay untouched, and new turns are added after the system message.